An organization on Legacy ZDR (legacy zero data retention) that wants its iOS or macOS App Attest app to use Claude Opus 5.6, Claude Fable 5.2 or another Covered Model has a side effect to weigh. The fix for the app's 400 errors is applied to a workspace, so Claude API requests made with that workspace's Developer API keys come under it along with the app's traffic. The fix is to turn on 30-day retention, which Covered Models require, for the app's workspace.